Before turning on an automated pull request agent, Marcus, who reviews tooling for his engineering group, asks a practical question: if the agent runs commands against GitHub, is a GitHub credential sitting next to the code it's running?

For PR Steward, the agent that works on a team's open GitHub pull requests in cloud sessions, the credential is its GitHub App's token. In an Anthropic-hosted environment, that token is kept outside the session's sandbox. The session still uses `gh` and `git` to talk to GitHub. By default, those requests pass through Anthropic's service, and the service adds the token to them.

Marcus can write both points into his review: the token is not stored in the sandbox, and routing `gh` and `git` requests through Anthropic's service is the default behavior. This describes Anthropic-hosted environments specifically, not self-hosted ones.